Slow responses in a sports-statistics chatbot are hard to diagnose, because Claude calls are a blank gap in the team's tracing dashboard. The organization has zero data retention (ZDR), and the lead engineer asks whether filling that gap changes anything and who ends up holding the traces.

OpenTelemetry export for `/v1/messages` supplies spans, the individual records in a trace. Each span has the same ZDR eligibility as the feature that produced it, under Legacy ZDR or the beta Enterprise Frontier Safeguards (EFS) ZDR. SDK spans travel directly from the team's environment to its exporter.

After delivery, the data sits outside Anthropic, with the service that the team picked, and that service's retention and access controls apply. Those settings are what the engineer should review. The export is not HIPAA eligible, although HIPAA organizations can export metadata.